**`stop_reason: "tool_use"` in a Claude API response**

A `stop_reason` of `tool_use` marks a Claude API response that calls client tools, which the developer's code executes. The response holds one or more `tool_use` content blocks, and a `text` block may come before them. Each has an `id` for matching results later, a `name` identifying the tool, and an `input` object that conforms to the tool's `input_schema`.

```json
{
  "id": "msg_01Aq9w938a90dw8q",
  "model": "claude-opus-5-6",
  "stop_reason": "tool_use",
  "role": "assistant",
  "content": [
    {
      "type": "text",
      "text": "I'll check the current weather in San Francisco for you."
    },
    {
      "type": "tool_use",
      "id": "toolu_01A09q90qw90lq917835lq9",
      "name": "get_weather",
      "input": { "location": "San Francisco, CA", "unit": "celsius" }
    }
  ]
}
```